Joining Compliance API data on organization identifiers requires care, because one field name holds two formats. Activity Feed, chat and project records use an ID that begins with `org_`, while the organizations list gives a bare UUID in `uuid`. The effective organization settings response follows the second format, so the value that matches `uuid` directly is its top-level `organization_id`.